**Q: How do XML tags work together with chain-of-thought prompting for Claude? Example wording would help.**

Chain-of-thought prompting has Claude explain its reasoning step by step, and XML tags mark where that reasoning goes. The evaluation answers in the Claude Cookbook guide "Retrieval augmented generation" (July 2, 2024) describe combining the two with tags like `<thinking>` and `<answer>`. The sample instruction reads:

```
Before answering, explain your reasoning step-by-step in <thinking> tags
```

Using tags only for general structure is a different thing. In the guide's recorded run, Claude 3.5 Sonnet as judge failed an answer that covered XML structure and task breakdown but never mentioned using `<thinking>` tags to prompt Claude to show its reasoning.